Every git host a Claude Code self-hosted runner's sessions use, github.com included, requires credentials that work without prompting once Anthropic no longer serves git for the runner. They can be shipped in the image or handled by a `checkout` lifecycle hook. Don't count on a credential that lived in the runner user's global git config: the runner deleted that config during the time the Anthropic git proxy flag, `--use-anthropic-git-proxy`, was set. This applies to self-hosted environments, in public beta for Team and Enterprise plans.